Detecting a failed tool in a Python agent built on Claude's beta tool runner takes dictionary lookups: the turn's tool results arrive as a dict with `role` set to `"user"` and a `content` list of blocks. Walk the list, test each block's `is_error` key, and raise to halt the loop.

```python
if tool_response is not None:
    for block in tool_response["content"]:
        if block.get("is_error"):
            raise RuntimeError(f"Tool failed: {json.dumps(block['content'])}")
```

The `None` check skips turns that had no tool call. On turns where `stop_reason` is `tool_use`, `tool_response` comes from `runner.generate_tool_call_response()`.